**Can we put our existing Anthropic commitment toward Webflow?**

You can. Webflow is sold through the Claude Marketplace, and an organization that already has an Anthropic commitment can apply it to the purchase. Webflow's Marketplace listing has a "Request to buy" option, and it invites organizations to contact the team to find the right buying path for their situation.